# Self-test: paths, methods and memory sync in self-hosted sandboxes

These exercises cover Claude Managed Agents (beta) workers, the processes that claim sessions from a `self_hosted` environment and run their tools.

**1. A deploy script fetches a skill bundle itself, and the agent can't execute the program inside. What is missing?**
The executable permissions. CLI and SDK workers preserve those recorded in the bundle when they extract it to `<workdir>/skills/<name>/`, but self-managed downloads must set them.

**2. A session has two memory stores attached. How many directories appear, and how does Go code learn the paths?**
Two, one local copy per store under `/mnt/memory/<store>/`. Go and C# read `MountPath` on the session's memory store resource, Java and PHP read `mountPath`, and the API field is `mount_path`. A typical value is `/mnt/memory/user-preferences/`.

**3. A container should serve a single work item claimed by `ant beta:worker poll --on-work`. Which Python `EnvironmentWorker` method fits?**
`handle_item()` (TypeScript: `handleItem()`; Go: `HandleItem()`), which returns once the worker is finished with the item's session. It also accepts items claimed by your own poller. `run()` (Go: `Run()`) would keep picking up new sessions indefinitely.

**4. The call passes only `work_secret`. Where do `work_id`, `session_id` and `environment_id` come from?**
From `ANTHROPIC_WORK_ID`, `ANTHROPIC_SESSION_ID` and `ANTHROPIC_ENVIRONMENT_ID`, because each omitted argument falls back to its matching variable.

**5. A running session makes no sandbox tool call for 40 seconds. Does the 15-second default trigger two syncs?**
No. `memory_sync_interval` (TypeScript: `memorySyncIntervalMs`; Go: `MemorySyncInterval`) is the shortest time between syncs, and it is checked after calls to tools in your sandbox instead of on a timer.

**6. Which option governs whether a locally deleted memory file is also deleted from the store?**
`memory_sync_deletions` (TypeScript: `memorySyncDeletions`; Go: `MemorySyncDeletions`).